`store.credentials_encryption_key` stays mandatory in four cases on a self-hosted Claude Managed Agents server with `store.backend: postgres`, whatever `store.allow_unencrypted_credentials` says. Those cases are a Docker Compose deployment, a configuration that sets `git.allowed_hostnames`, OAuth credentials stored without a secret manager, and a database that has had a key at any time. The key encrypts credentials stored in the database. If its only copy is lost or overwritten, the credentials that it encrypted are lost too.